**Choosing where to save a skill for the Claude Agent SDK**

How widely a skill should be available decides where its directory and `SKILL.md` file belong. If you want it in every project you work on, save it under `~/.claude/skills/`, which makes it a personal skill. If it should apply to the current project alone, save it under `.claude/skills/`, making it a project skill. These two locations are the most common of the discovery levels used with the Claude Agent SDK.